**Worked Example: Scoring Hypothetical Risks with the risk-assessment Skill**

This example applies the risk-assessment skill from Anthropic's Operations plugin (repository anthropics/knowledge-work-plugins) to an imagined team reviewing a vendor. The ratings, mitigation and owner below are invented for illustration, while the categories, matrix and fields come from the skill.

**Categorizing.** Among the skill's categories, Operational covers process failures, staffing gaps and system outages. Financial covers budget overruns, vendor cost increases and revenue impact. Compliance covers regulatory violations, audit findings and policy breaches. The imagined team lists a vendor cost increase (Financial), a system outage (Operational) and a staffing gap (Operational).

**Scoring.** The skill's matrix turns likelihood and impact into a risk level. At low, medium and high impact, high likelihood yields Medium, High and Critical; medium likelihood yields Low, Medium and High; and low likelihood yields Low, Low and Medium.

- The cost increase, judged high likelihood and medium impact, scores High.
- The outage, judged low likelihood and high impact, scores Medium.
- The staffing gap, judged medium likelihood and low impact, scores Low.

**Recording.** Each risk is documented in seven fields of a risk register. The top entry might read:

- **Description** (what could happen): The vendor raises its price at renewal.
- **Likelihood**: High
- **Impact**: Medium
- **Risk Level**: High
- **Mitigation** (what is being done to reduce likelihood or impact): The team is collecting quotes from alternative vendors before renewal.
- **Owner** (who is responsible for managing the risk): Procurement lead
- **Status**: Open

Likelihood and Impact each take High, Medium or Low, and Risk Level adds Critical to that scale. Status takes one of four values, so the entry above, now Open, could otherwise be marked Mitigated, Accepted or Closed.